The CDK stack in anthropics/riv2025-long-horizon-coding-agent-demo, an archived demo repository built for AWS re:Invent 2025, creates four core resources according to its infrastructure README. An ECS Fargate cluster provides managed container orchestration. An ECS service keeps a container always on, with `desiredCount: 1`. An ECR repository stores container images, and an EFS file system provides persistent file storage. AWS Backup takes a daily snapshot of the EFS file system and retains it for 35 days.